**Turning retention on or off for a Workspace in a zero data retention organization**

An organization with zero data retention turns retention on for a Claude API Workspace by switching to the type `external`. It turns retention off with the type `none`, which also detaches the External Storage from that setting. Moving to `internal` is a step such an organization must take through the Console. All three types are values of `inference_data_privacy.safeguards_storage`, a beta field that needs the `efs-2026-10-01` value in `anthropic-beta`.

```json
{
  "inference_data_privacy": {
    "safeguards_storage": {"type": "external", "external_storage_id": "estrg_..."}
  }
}
```